**Exposing a Java method as an MCP tool with Spring AI**

To make an ordinary Java method callable by an LLM through a Model Context Protocol (MCP) server built on Spring AI, the developer marks the method and gives it a short description of what it does. The weather server does this for its forecast lookup, which takes two `double` values:

```java
@Tool(description = "Get weather forecast for a specific latitude/longitude")
public String getWeatherForecastByLocation(double latitude, double longitude) {
    // forecast logic
}
```

The marker doing the work is Spring AI's `@Tool(description = "...")` annotation, which keeps creating and maintaining MCP tools simple.